The Cyber Verification Program (CVP), through which Anthropic adjusts Claude's cyber safeguards for verified security professionals, gives unsuccessful applicants another chance. An applicant who isn't approved can reapply after seven days. Because a submitted CVP application can't be edited or canceled, the answers in the new application should be reviewed before it is submitted.